Credential rotation is the second step in responding to an exposed machine for Claude Code's self-hosted Agent Proxy, after the old proxy is cut off. Rotate every credential that the old proxy could read. The list includes bundle credentials, the credentials of each connector added without a bundle, and sign-ins that sessions sent through the proxy.